Helen handles the administration for her husband's plumbing business. She has heard that there is a Claude add-on for companies of their size, but she has abandoned enough half-configured software to want a guide that ends with real work done.

The Claude Academy resource "How to install and use the Claude for Small Business plugin" is built that way. It has four stages:

1. Install the Claude for Small Business plugin.
2. See what is in it.
3. Customize it for the business.
4. Run a first task.

By the end, Helen will have the plugin tailored to the plumbing business and a first task already done. The resource is one of three listed under "Start here" in the Claude Academy collection "Claude for small business", at https://academy.claude.com/collections/small-business.